Claude Opus 5.6 is one of the Covered Models, and on Claude Platform on AWS these models require 30-day data retention unless the organization qualifies to use them under Zero Data Retention (ZDR). Whether an organization qualifies is a question for its Anthropic account representative. When the answer is no, two paths remain: keep the workloads that need ZDR on a model without the 30-day requirement, or look at the other ways to use a Covered Model.